Judging the developability of 6–13 kDa helical miniproteins is hard because rule sets made for antibodies, including the Therapeutic Antibody Profiler and clinical-stage assay panels, were calibrated on IgGs and do not carry over, and no validated computational equivalent exists for de novo miniproteins. A reviewer can instead compute the same descriptors for the designs and for small proteins given to patients, then read one against the other. Anthropic's Binder Gauntlet back-tests provide that public reference panel and its computed ranges, with no pass line, and the `binder-gauntlet` skill's Part B reports a user's designs next to it under Principle 4.